No secret argument appears in the Python line `client = anthropic.Anthropic()`, yet that client can verify Claude Managed Agents (beta) webhook deliveries. It reads the key from the environment. The value it needs is the 32-byte secret, starting with `whsec_`, that is generated when you create the webhook endpoint. Copy it into secure storage at creation time, because it is never shown again. The environment variable that must hold it is named `ANTHROPIC_WEBHOOK_SIGNING_KEY`.